**A click failed halfway through a batch of browser actions. Keep going?**

*Claude asked for a click, some typing and a screenshot in one turn, and the click failed. Should I try the remaining two anyway?*

Stop at the failure. When you execute calls from the Claude API's browser toolset (`browser_toolset_20260801`) yourself, the failed call gets a `tool_result` with `is_error: true` and a description of what went wrong. The later calls in that turn aren't run, but they still need answers. Give each of them `is_error: true` and this exact text:

```text
Not executed: an earlier action in this turn failed.
```

In your case `left_click` gets your error description, while `type` and `screenshot` both get the fixed sentence, word for word. All three results echo `"toolset_name": "browser"`.